# Case study: establishing a baseline before cutting Claude API costs

The Claude Cookbook guide "Cost Optimization on the Claude API," published August 9, 2026, began its optimization work by measuring an agent that nobody had tuned. The agent adjudicated insurance claims on an Opus model at `effort=high`, with a full tool loop, no prompt caching and no context management. It ran against ten claims with human-labeled verdicts (APPROVE, DENY, FRAUD or SUPERVISOR).

The run got 10/10 correct in 36 turns. It cost $2.9063 in total, or $0.2906 per task, and individual claims ranged from $0.2355 to $0.4194. Roughly $0.29 per task became the figure that every later optimization had to beat.

A baseline supplies a second number as well: the quality bar, meaning the pass rate that must hold while cost falls. For insurance claims, a wrong label costs more than the inference savings could recover, so the guide held the bar at near-100% accuracy. A cheaper configuration counted only if all 10 eval cases still came out right. The incentive to save was real, because at a million claims a year each cent removed from cost per task is worth about $10K annually.

One run is weak evidence. Model outputs are nondeterministic, so an identical configuration can produce a different pass rate and a different cost per task the next time. An audit of a production agent should run many parallel trials and decide from the distribution of results.

With the baseline recorded, the guide turned to prompt caching, which reuses an already-processed prompt prefix across calls. It is usually the first lever pulled, since it saves a great deal in multi-turn conversations and does not come at the expense of output quality.